**Numbers for the quarterly review**

A financial analyst is drafting the quarterly business review and needs figures for how much the company has billed its customers. The data lives in Sequence, and she would prefer asking for it directly to assembling it from downloaded files.

Revenue reporting is covered by the Sequence connector for Claude, which can pull invoiced revenue to support reporting and analysis. Four of the connector's tools concern revenue:

- `getInvoicedRevenue`
- `getRevenueJournal`
- `listRevenueJournals`
- `getRevenueWaterfall`

The connector's purpose is to let users answer revenue and billing questions in plain language instead of navigating dashboards and exports. After adding it to Claude from the Claude marketplace, the analyst can ask Claude for the company's invoiced revenue and use the result in her review.